**`UserPromptSubmitHookInput` in the Python Agent SDK**

`UserPromptSubmitHookInput` is the input type for `UserPromptSubmit` hook events, which the Python Agent SDK (`claude-agent-sdk`) calls when a prompt is submitted. It inherits the fields of `BaseHookInput`, which all hook inputs share, and adds two of its own. `hook_event_name` is always `"UserPromptSubmit"`, and `prompt` is a `str` holding the submitted prompt.

```python
class UserPromptSubmitHookInput(BaseHookInput):
    hook_event_name: Literal["UserPromptSubmit"]
    prompt: str
```